Executives deciding on infrastructure investments, engineers wanting to know what their code really costs, and finance teams tying spending to specific business outcomes each need a different view of cloud costs. Anthropic's case study says all three groups get that view by conversing with Claude on the platform built by Pelanor, a small European company working in FinOps, the management of cloud spending.